Five minutes is the default lifetime (TTL) of a prompt cache on the Claude API. To cache a long system prompt at that default from Go, wrap the text in an `anthropic.TextBlockParam`, place it in the request's `System` slice, and give the block a cache marker. The Anthropic Go SDK function that produces this marker is `anthropic.NewCacheControlEphemeralParam()`.

```go
params := anthropic.MessageNewParams{
    Model:     "claude-opus-5-6",
    MaxTokens: 16000,
    System: []anthropic.TextBlockParam{{
        Text:         longSystemPrompt,
        CacheControl: anthropic.NewCacheControlEphemeralParam(),
    }},
    Messages: []anthropic.MessageParam{
        anthropic.NewUserMessage(anthropic.NewTextBlock("What is the capital of France?")),
    },
}
```